A release engineer, Tomasz, wants his TypeScript Agent SDK dashboard to flag turns where the agent was doing its standing job, such as a stored nightly prompt, apart from turns that merely report finished background work.

He should test the message's `origin` for `kind: "task-notification"` with `subkind: "scheduled-trigger"`. The `subkind` field needs Claude Code v2.1.213 or later. This value marks a cloud scheduled task's stored prompt, delivered because one of the task's triggers fired: its schedule, its API trigger, its GitHub trigger, or **Run now**. The name therefore covers more than timers, and a run started with **Run now** carries it as well. A prompt that an application declares as a scheduled run (TypeScript Agent SDK v0.3.280 or later) gets the same value.

Claude Code frames these messages to the model as the session's assigned task, using a different notice from the one attached to other task notifications.